One deployment directory can have several Docker Compose projects, and removing a Claude Enterprise MCP tunnel means stopping all of them. Begin in that directory with `docker compose stop tunnel-client && docker compose down`, which halts the tunnel client and clears the containers. Take any daily renewal of the install off the host's schedule. Then check `docker compose ls -a`, and for each other project it lists from the directory, pass the project name with `-p` twice:

```bash
docker compose -p <name> stop tunnel-client && docker compose -p <name> down
```